Step 3 of drafting an AI diligence statement, the written acknowledgment of AI's role in a piece of work, is to adapt it for the audience by asking Claude or whichever AI tool is helping to adjust it. Different audiences need different levels of detail. A statement in an internal strategy document might be brief, while one that accompanies a regulatory submission should be thorough.